Jonas handles releases for a small mobile studio. His team installed a Claude Code plugin with a deployment skill, and he remembers what the skill does but never which plugin prefix goes in front of its name. He keeps the full string in a text file to copy from.

Command completion in Claude Code makes the file unnecessary, because a plugin skill also matches on its bare name, the part after the plugin prefix. If the skill is named `myplugin:deploy-app`, typing this is enough to find it:

```
/deploy
```

When Jonas inserts the match, Claude Code writes out the full name for him:

```
/myplugin:deploy-app
```

He needs only the first letters of the skill's own name, and the prefix is filled in on insertion.